At a small record label, an agent uses its own toolset plus two MCP servers, one for the release calendar and one for artwork. The Rust client replies to every tool call it sees, and its approval function cannot tell which server a `publish` call belongs to.

With Claude Managed Agents (beta), `AgentToolUse` and `AgentMcpToolUse` events need a reply only when `evaluated_permission` is `Ask`. MCP calls also carry `mcp_server_name`, which can be joined to the tool name. `approve` below is the developer's own function; it asks a person or applies a rule, and denies when the run is unattended.

```rust
use anthropic::types::beta::sessions::events::{
    BetaManagedAgentsAgentEvaluatedPermission as Permission,
    BetaManagedAgentsEventParams as UserEvent, BetaManagedAgentsStreamSessionEvents as Event,
    BetaManagedAgentsUserToolConfirmationResult as Decision, EventSendParams,
};

let events = client.beta().sessions().events();
let confirm = |id: &str, allowed: bool| {
    let decision = if allowed { Decision::Allow } else { Decision::Deny };
    let event = UserEvent::user_tool_confirmation(id, decision);
    events.send(EventSendParams::builder().session_id(&session.id).events([event]).build())
};

match event {
    Event::AgentToolUse(call) if call.evaluated_permission == Some(Permission::Ask) => {
        confirm(&call.id, approve(&call.name, &call.input)).await?;
    }
    Event::AgentMcpToolUse(call) if call.evaluated_permission == Some(Permission::Ask) => {
        let name = format!("{}/{}", call.mcp_server_name, call.name);
        confirm(&call.id, approve(&name, &call.input)).await?;
    }
    _ => {}
}
```